Kofi is writing typed client code for a fintech startup and needs the right shape for the part of his request that says which teams an export should cover.

For the Claude API's telemetry destinations, which are OpenTelemetry destinations registered for an organization, that shape is `TelemetryDestinationWorkspacesParams`. It describes which of the organization's workspaces a destination covers, as a create or update request sets it, and it is one of three types:

```
TelemetryDestinationWorkspacesAllParams
TelemetryDestinationWorkspacesIncludeParams
TelemetryDestinationWorkspacesExcludeParams
```

The name without `Params`, `TelemetryDestinationWorkspaces`, describes a destination's coverage itself; the `Params` version is the request-side form. Kofi uses it both when creating with `POST /v1/organizations/telemetry_destinations` and when updating with `POST /v1/organizations/telemetry_destinations/{destination_id}`.